**Telling Claude to skip what it is unsure of when narrating slides**

Acronyms and other items of uncertain meaning should stay out of a text version of a slide deck, so the request to `claude-sonnet-5-5` says so directly:

```text
Do not talk about any things, especially acronyms, if you are not exactly sure you know what they mean.
```

The same instructions have Claude speak as the person giving the talk, in this case Twilio's CFO presenting Q4 2023 earnings. A different kind of deck calls for changed details, while the overall structure stays mostly intact. These lines belong to the Claude Cookbook's slide deck narration prompt for the Claude API.